**`client.Beta.Agents.Versions.List` in the Anthropic Go SDK**

`client.Beta.Agents.Versions.List` is a beta method in the Anthropic Go SDK (anthropic-sdk-go) that lists the versions of one agent. It takes a context, the agent's ID as a string, and an `anthropic.BetaAgentVersionListParams` value, then sends GET /v1/agents/{agent_id}/versions. The items in the returned cursor page have the type `anthropic.BetaManagedAgentsAgent`. `List` is the only method under `client.Beta.Agents.Versions`.

```go
client.Beta.Agents.Versions.List(ctx context.Context, agentID string, params anthropic.BetaAgentVersionListParams) (*pagination.PageCursor[anthropic.BetaManagedAgentsAgent], error)
```